**Our Support tools Bundle works in the support channel. A coworker wants to attach it to the whole Slack workspace "to save clicks." Does that change anything?**

It changes the reach considerably. In Claude Tag, a Bundle is a named set of access, and where Claude can use it follows the attachment, known as a Bundle target. Attached to the support channel, Support tools is available to Claude in that channel. Attached to the workspace, it is available across the workspace, in public channels as well as private ones.

Members of a channel can use that channel's Bundles through Claude, so review the contents first. If Support tools is sensitive, attach it only to private channels. The Claude Tag API that manages these attachments is in beta and open to Claude Enterprise organizations only.